**The DevTools port is bound to loopback only, so web pages can't touch it. Or can they?**

They can, if your only network rules are enforced outside the browser's container. A Kubernetes NetworkPolicy or a cloud firewall doesn't see loopback traffic inside the container. In a deployment of the SDK browser toolset (beta, Python and TypeScript) that relies on such rules alone, a page can reach the DevTools port. That port shows a list of the browser's open tabs, along with the address that controls each tab.

DevTools is one case of a wider gap: anything else listening on the container's loopback is reachable the same way. A URL policy doesn't close it, because a redirect or a link Claude clicks can still take the browser to `localhost` or `127.0.0.1`.